**Worked examples: three Bundle errors with three status codes**

A Bundle in the beta Claude Tag API grants access to repositories and holds Bundle Domains. The cases below show how requests about a Bundle can fail with 400, 403 or 409.

**Case 1, HTTP 400.** A Bundle grants write access to a repository. An administrator sends a request that adds the same repository to `read_only_repositories` and omits `repositories`. The API responds with `repository_writable`. Its details, a `BetaRepositoryWritableErrorDetails` object, contain a `repositories` array. Had the request added several such entries, each would appear there as sent and in the order sent. Both conditions define this error: the write access that the Bundle grants, and the absence of `repositories` from the request.

**Case 2, HTTP 403.** An organization does not have Bundle Credentials enabled, and a request returns `claude_tag_credentials_not_enabled`. The cause is the state of the organization. An organization owner can delete the credential in claude.ai.

**Case 3, HTTP 409.** A request describes a Bundle Domain whose `match` and `action` are the same as those of another Bundle Domain in the Bundle. The API responds with `domain_already_exists`. The details name the other Bundle Domain in `domain_id`, an identifier that begins with `apr_`.

The details differ in how much they add. Case 1 returns the caller's own entries, case 3 returns the identifier of the Bundle Domain that clashes, and case 2 returns only `error_code`.